A podcast-hosting startup has a developer who summarizes episode transcripts with a local shell script that calls the Claude API. He pasted his `ant auth login` access token into the script once, and each time it expires he fetches another by hand. He is about to write his own expiry check.

The `ant` command-line tool already does that check. The command `ant auth print-credentials --access-token` prints the active profile's access token, and when the token is expired or near expiry, it refreshes the token first. He replaces the pasted value with a call to the command in his `curl` request:

```bash
-H "Authorization: Bearer $(ant auth print-credentials --access-token)"
```

Because the shell runs the inner command with each request, any needed refresh happens just before the token is sent.